**Q: I'm sketching out an app that chats with people and adapts to each person a bit. Which of Claude's abilities are the ones I'd actually be leaning on?**

Two stand out for interactive, personalized systems: question answering and text analysis.

Question answering supplies the interactive part. It is the capability behind chatbots, for example customer support bots or educational AI tutors.

Text analysis supplies the personalization. Understanding the sentiment and preferences expressed in a person's text lets your app tailor the experience to that person.

The evaluation log of the Claude Cookbook guide "Retrieval augmented generation" (July 2, 2024) named this pair, based on the Claude documentation of that time. For your app, the chat relies on the first capability, and adapting to each user relies on the second.